**We're on a Claude Team plan. Can we turn off the Gmail, Calendar, and Drive integrations for everyone, or is it up to each person?**

Both levels are possible. On Claude Team and Enterprise plans, an Owner or Primary Owner can disable the Google Workspace connectors for the whole organization in Organization settings > Connectors. Individual users can also disable specific tools for themselves from the chat interface. To do that, they click the plus sign in the chat, hover over "Connectors," and toggle off the connectors that they don't want.